**Q: How can I get a check to run on its own whenever one particular Claude Code skill does its job?**

Embed it. An embedded verification check fires automatically as part of the producing skill, the skill that creates the work, so it belongs to one specific workflow and runs without you asking. Delba de Oliveira's July 22, 2026 article on verification loops says the simplest version is a one-line append to the producing skill's body. Its example adds this to a `scaffold-component` skill that creates React components:

```
After creating the component file, run eslint on it and
address any errors before reporting completion.
```

Embedding works only on skills you can edit; for built-in or plugin-managed skills, chain instead.